**Context editing for old tool results**

Context editing is the Claude API feature to use when old tool results are what you want cleared from a conversation. On models with preserved thinking, it takes the place of cutting or summarizing older turns in your own code. Those client-side approaches make the thinking in the turns you keep invalid, which then has to be removed or handled by sending `"drop_block"`, and each new cut invalidates it again.